In Anthropic's finance plugin (anthropics/knowledge-work-plugins), the `reconciliation` skill names five common reasons that a general ledger (GL) control account differs from its subledger. Manual journal entries may be posted to the control account without being reflected in the subledger. Subledger transactions may not yet have been interfaced to the GL. Batch posting may create timing differences. Reclassification entries may be made in the GL with no subledger adjustment. Finally, system interfaces may have errors, or postings may have failed.